A `demand-letters/[slug]/` folder in the litigation-legal plugin of Anthropic's claude-for-legal repository holds the files for one demand letter, with the slug serving as the folder's name. Three files live inside:

```
demand-letters/
└── [slug]/
    ├── intake.md
    ├── draft-v1.docx
    └── checklist.md
```

`intake.md` covers context gathering, strategy, leverage and privilege filters. `draft-v1.docx` is the letter itself, joined by v2 and v3 as it is iterated. `checklist.md` is the post-send checklist, which covers delivery, copies, calendared deadlines and follow-up.